A contributor editing a lesson data file names one entry `vocabulary` and expects it to appear as a formatted glossary automatically. He wants to know whether the name alone does that.

It does not. In `differentiation.json`, the baseline file of Anthropic's k12-lesson-differentiation skill, key names in the `shared` content registry carry no special rendering. The one exception is `standard`, which assembles `standard_code` and `standard_text`. Vocabulary has to be composed as a block, such as a `table`.

A key's value can take any of these shapes:

```
<any key you choose>: string
 | block | block[]
 | {teacher: …, student: … or null, stimulus?: block[]}
```

It can be a plain string, a single block, an array of blocks, or a faceted object with a teacher version, a student version that may be null, and optional `stimulus` blocks.